**What does "Plugin not loaded: its manifest ... was not read" mean in Claude Code?**

Claude Code couldn't confirm that a marketplace plugin's manifest, the file at `.claude-plugin/plugin.json`, is inside the plugin. For a plugin in a local marketplace, it also couldn't confirm that the manifest is inside that marketplace. The result is that nothing from the plugin loads.

You'll find the message in the **Errors** tab of `/plugin`. Read the reason at the end, which says what Claude Code found. In this example, the plugin's `.claude-plugin` folder is a symlink leading outside its local marketplace:

```text
Plugin not loaded: its manifest /home/user/my-marketplace/my-plugin/.claude-plugin/plugin.json was not read, because it resolves to /home/user/dotfiles/my-plugin/.claude-plugin/plugin.json, outside the plugin directory and its marketplace directory
```